**Team views and Slack-user views do not mix**

A single call to Get Per-User Cost (`/v1/organizations/analytics/user_cost_report`, legacy, Claude Enterprise plans) cannot both work by RBAC group and split Claude Tag usage, meaning Claude in Slack, by Slack member. Filtering to teams with `rbac_group_ids[]` rules out the Slack-member split, and so does grouping by team with `group_by[]=rbac_group_id`. The dimension that is incompatible with those two options is `claude_tag_user_id`, the Slack user ID breakdown.